**`--raw-output` is not shorthand for `--format raw`**

`--raw-output` (`-r`) in the `ant` CLI for the Claude API strips the JSON quotes from string results, much as `jq -r` does. `--format raw` is a distinct option: it prints the raw JSON bytes of the response body and does not auto-paginate. The difference matters on list endpoints when you also use `--transform`, the flag that filters output with a GJSON path. Under `--format raw` the path runs against the pagination envelope that wraps the items, not against each item.

```bash
ant models list --format raw
```